A home module, in the Claude Code Migration Kit's `RULEBOOK.md` template, is the canonical owner of a shared type or helper that translated files import. The template requires one for every such type and helper, and it names the value union, type-dispatch helpers and repr emulation as things that need an owner. It gives the reason in one sentence: "An unassigned shared type becomes N incompatible local copies."